Chats started in claude.ai after a user's first import won't show up on their own in the provider-routed desktop app, because the import copies once and doesn't sync. The fix is to run it again, which adds the newer chats and produces no duplicates. The organization picks a cutoff date, the final day of access to work in claude.ai; users repeat the import that day and finish hand-moving everything else beforehand. This is how import works when migrating from Claude Enterprise to Claude Desktop on 3P, meaning Claude Desktop on a third-party provider.